**Q: I added an argument containing a `%` to our helper settings, and now Claude Desktop on 3P says the configuration can't be used. What did I break?**

The percent sign is the cause. Entries in `inferenceCredentialHelperArgs`, the array of arguments passed to the credential helper that prints your inference token, have to follow these rules:

- An entry cannot be empty.
- An entry cannot contain a double quote (`"`).
- An entry cannot contain a percent sign (`%`).
- An entry cannot contain a control character.

A single bad entry is enough. Claude Desktop on 3P then does not run the helper, and it tells the user that the configuration can't be used until the entry is fixed. Remove the `%`, and check the remaining entries against the other three rules.